Every nightly run of Ingrid's sync job returns exactly 20 workspaces for a telemetry destination, yet she knows her university's research group added far more than that. The round number looks suspicious.

Twenty is the default page size of the Claude API's List Telemetry Destination Workspaces endpoint, part of the beta organization API. The optional `limit` query parameter sets how many entries come back per page, and it accepts any value from 1 to 1,000. Raising it cuts the number of requests Ingrid makes:

```bash
curl "https://api.anthropic.com/v1/organizations/telemetry_destinations/$DESTINATION_ID/workspaces?limit=1000" \
    -H 'anthropic-version: 2026-10-21' \
    -H "Authorization: Bearer $ANTHROPIC_API_KEY"
```

Since 1,000 is the ceiling, her job should still check `next_page` in the response and keep fetching until that value is null.